**Q: My understanding is that before Runway Agent, getting professional results from AI video depended on a handful of specialists. Is that how Runway sees it?**

Yes. In Anthropic's case study on Runway, the know-how for choosing which media model suited each shot, prompting each one and holding continuity across all of them lived with a few creative experts. That left a wide gap between their output and what everyone else got from the same models. Anthony Maggio, Chief Product Officer at Runway, described the shift this way: "Media models improved so much that the hard part stopped being 'can the model make this shot' and became 'can anyone direct ten models to make one coherent piece.'"